An administrator on Microsoft Foundry, Amazon Bedrock, or Google Cloud's Agent Platform may allow a model version in `availableModels` and still not find it in Claude Code's `/model` picker. On these providers, only IDs beginning with `anthropic.` (Mantle model IDs have that prefix) receive an added row. Showing a different allowed version that has no built-in row takes a second step: enter its provider-format ID in a `modelPicker` lineup.